**Q: New to Google Cloud. What's the very first thing to do there for Claude Desktop on 3P, and do I redo it if we change sign-in methods?**

Start by enabling the **Vertex AI API** for your project in the Google Cloud console. You need a project where you have Owner or Editor access. The Google Cloud setup for Claude Desktop on 3P is completed once per Google Cloud project and applies whichever authentication approach you chose for Google Cloud's Agent Platform (formerly Vertex AI). After the API is on, the remaining steps are enabling the Claude models in Model Garden, granting users access through IAM and, optionally, federating to your identity provider.